**The athlete meal plan example**

The athlete meal plan prompt is the worked example that Claude Academy's "Claude with Amazon Bedrock" course uses to teach prompt engineering. The prompt generates a one-day meal plan for an athlete from four pieces of information: height, weight, physical goals and dietary restrictions. The course tests it with the improved evaluation pipeline found in the notebook `001_prompting.ipynb`.